**I like stateless code, so my wrapper never forwards the `container` value and every request gets a clean sandbox. Any catch?**

One. With programmatic tool calling on the Claude API, where Claude's code calls your tools from a code execution container (`code_execution_20260120` or later), leaving out the container ID ordinarily just creates a new container for that request, and sending an earlier ID keeps state. That choice disappears while a programmatic tool call is waiting for your result: the API rejects that request if the ID is missing. Your wrapper has to forward the ID from the paused response, as in the Python SDK:

```python
response = client.messages.create(
    model="claude-opus-5-6",
    max_tokens=4096,
    container="container_xyz789",  # ID from the paused response
    messages=messages,  # full history plus the tool_result
    tools=tools,        # same tools as the original request
)
```

When no call is pending, dropping the ID is fine.